**Rendering an MCP Apps UI resource attached to a tool**

To show the UI resource that an MCP server attached to one of its tools through MCP Apps, a TypeScript Agent SDK application takes the resource's `ui://` URI, retrieves it using `readMcpResource()`, and handles the rendering in its own code. The URI comes from the tool's `_meta` in `McpServerStatus` (Agent SDK v0.3.280 or later, when the `init` message's `capabilities` include `mcp_tool_ui_meta_v1`), under either `ui.resourceUri` or `ui/resourceUri`.

```typescript
function uiUri(meta?: Record<string, unknown>) {
  const ui = meta?.ui as { resourceUri?: string } | undefined;
  return ui?.resourceUri ?? (meta?.["ui/resourceUri"] as string | undefined);
}
```